**Question:** Whose job is it to flip on the Compliance API when a company runs Claude Enterprise? My manager assumed each team's admin would handle their own linked org.

**Answer:** It isn't done team by team. In Claude Enterprise, the primary owner enables the Compliance API, and that single action applies to every linked organization at once. If your company is set up under Centralized Management, the role that enables it is a parent organization owner instead. So find out which arrangement you have, then take the request to the primary owner or to a parent organization owner. Other kinds of organizations, including those with Enterprise Frontier Safeguards, are covered in the "Set up the Compliance API" guide.